Allow up to 2 hours for Anthropic Human Review to turn off when you move a workspace onto your own bucket under Enterprise Frontier Safeguards (EFS, in beta on Claude Platform). To verify the result, go to the Claude Console's Workspaces page, open the side panel for that workspace, and read the **Case review by** line. **My organization** means that Anthropic Human Review is off. Any other value is a reason to hold back real traffic and reach your Anthropic account team first.